**To keep my agent's overall token use down I've been lowering effort. Is that the right knob?**

Effort is a different knob from the one you describe. On the Claude API, the effort parameter governs how thoroughly Claude reasons about each step. The cap on total work across an agentic loop, meaning everything done in response to one user message without tool results, comes from a task budget. Task budgets are an advisory allowance, in beta behind the `task-budgets-2026-03-13` header. The two settings complement each other, so with `claude-opus-5-6` you can ask for thorough reasoning per step and still bound the loop:

```python
output_config={
    "effort": "high",
    "task_budget": {"type": "tokens", "total": 64000},
}
```